Some requests can't be met when Claude is signed in to an Outlook.com, Hotmail, Live, or MSN address: setting an automatic reply or a mail filter, looking in a shared mailbox or shared calendar, or checking when other people are free. Anything involving SharePoint, Teams, or a meeting transcript is unavailable as well. These are the exclusions of a personal Microsoft account in the Microsoft 365 connector, the account type offered on Free, Pro, Max, and Ultra plans.